The Amplitude connector for Claude has three "manage" tools and two "search" tools, so called for the first word of their names. The "manage" tools are `manage_amp_entities`, `manage_amp_events` and `manage_amp_properties`. The "search" tools are `search_amp_data_taxonomy` and `search_amp_entities`. All five appear among the 24 tools on the connector's Claude marketplace listing.